**Worked example: about 44 tests that stopped firing**

Anthropic CI (Continuous Integration) engineer Sachin Malhotra recounted this incident in an article dated August 18, 2026. His team uses Claude Tag, which places Claude in Slack channels, as the on-call first responder for CI/CD failures.

*The report.* At 10pm, while Malhotra was on call, a colleague messaged him on Slack that roughly 44 tests on a new service weren't firing. He cited this as an example of one trigger for the on-call Claude: a CI team member reporting an issue in the on-call channel. A different route exists for the rest of the company. Anyone can open an incident through an internal page, and if it is marked as a CI infrastructure incident, a Slack channel is provisioned and the on-call Claude picks it up.

*The investigation.* Malhotra pulled in @Claude and asked what it saw. Claude Tag is the interface for such per-turn instructions during an incident, and it holds memory across the on-call channel. Claude found that the tests had disappeared when a feature flag was turned on that morning, and that reverting the flag would be safe.

*The fix and the check.* Malhotra asked his colleague to revert the flag. Three minutes later Claude pinged him on Slack, verifying that the skip rules had been removed and the error rate was back to baseline.

*The wider record.* By Malhotra's account, Claude posts its first evidence-grounded analysis a median of 14 minutes after an incident opens, and in the fastest cases its first report names the root cause within 4 minutes. He also wrote that Claude authored the first situation report in every recent incident that had one.